# Who replaces a leaked connect token on a Claude Enterprise MCP tunnel

A connect token is the credential that a cluster or host uses to connect to an MCP tunnel in Claude Enterprise. Someone who copies it could take requests meant for your MCP servers. Revoking the token disconnects every cluster or host that used it until that machine gets a replacement, and two people share the work of replacing it.

The Owner (an Owner or Primary Owner of the organization) works on the tunnel's page, reached from **Organization settings > Tunnels** in claude.ai. For each cluster or host that used the leaked token, the Owner creates a token under **Connect tokens** and sends it through the organization's secrets manager. The engineer who runs the tunnel stack then deploys each one.

Deployment depends on how the install holds its token:

- **Helm, with a token you store yourself:** move to a new Kubernetes Secret. Record the old name from `tunnel.connectTokenSecret`, create the new Secret, set that value to the new name, apply the change, check which Secret the pods read, and delete the old one last.
- **Helm, with a secrets tool that writes the token:** the existing Secret stays. The tool writes the new token, the engineer confirms that the Secret holds it, and a new value for `tunnel.tokenVersion` restarts the pods once applied. The leaked token is never written back.
- **Docker Compose:** the token goes into `data/connect-token`, and the tunnel client is recreated.

On Helm, a pod that is Ready is connected to Anthropic. The rollout is finished when no old pod remains and every new pod is Ready.

Order matters if the tunnel's certificate authority (CA) was also revoked. The new connect tokens are deployed first, and the revoked CA is replaced after that.